**Which merchant writes trigger the approval prompt in commerce-agents**

Two tools carry the `always_ask` setting, under which the Managed Agents platform prompts for approval: the one that makes a change live and the one that stores a memory. The first, `apply_change`, also needs change provenance and runs the guardrails again. The second, `save_memory`, validates and filters what it writes. Discarding a change with `discard_change` is a write as well, and its listed requirement is change provenance. All three tools are served by merchant-mcp-server in the anthropics/commerce-agents repository.